**Q: When summarizing a graph entity with Claude, outgoing edges are enough context, right?**

Outgoing edges leave out every relation in which the entity is the target. The `summarize_entity(name)` function in the Claude Cookbook knowledge graph guide passes both directions. Its graph `G` is a NetworkX `MultiDiGraph`, a directed graph that allows several edges between two nodes, and each edge carries a `predicate`. The Python code:

```python
relations = (
    "\n".join(
        f"- {name} --{d['predicate']}--> {tgt}" for _, tgt, d in G.out_edges(name, data=True)
    )
    + "\n"
    + "\n".join(
        f"- {src} --{d['predicate']}--> {name}" for src, _, d in G.in_edges(name, data=True)
    )
)
```

`G.out_edges` yields lines of the form `- name --predicate--> target`, while `G.in_edges` yields `- source --predicate--> name`. The arrow preserves direction, which matters: "Armstrong commanded Apollo 11" is a different edge from its reverse. The combined text fills the prompt's known relations slot.